**Q: When I record a skill in Claude for Mac, it only sees the app I'm working in, right? My task starts with a login, and I usually leave my messages open.**

No, the capture is wider than that. Recording a skill in Cowork in Claude for Mac captures everything on your screen for the whole session, plus anything you say.

Before you start, close the files, apps, and conversations you don't want included, and that covers your messages window. While recording, don't type passwords or secrets, and don't display sensitive information or private conversations. For your task, the practical approach is to log in first and begin recording afterward. Recording is available on the Pro, Max, Ultra, and Team plans.